A regional newspaper group is adding a second install of the software that links claude.ai to its photo-archive MCP server. The Owner reaches for the button that makes a brand-new connection, then stops to check.

For another install of an existing Claude Enterprise MCP tunnel, no new tunnel is created. The Owner opens the existing tunnel's page and makes a connect token, the credential that a tunnel client connects with:

1. Under **Connect tokens**, click **Create connect token**.
2. Enter a name, chosen for this install.
3. Select a lifetime under **Expires in**.
4. Copy the token, which is shown once.
5. Record when it expires, so the date can be tracked.

Any tunnel client holding this token can receive any request for the tunnel. If the group only needs one more host beside a running Docker Compose install, the "Add a host" procedure applies instead.